# Questions and Answers: Common Failures in the Zoom Video SDK for Web

These answers concern the Zoom Video SDK for Web, the JavaScript library for custom browser video sessions, as described by the Zoom plugin's `video-sdk/web` skill in Anthropic's knowledge-work-plugins repository.

**Why does `getMediaStream()` return undefined?**
The call came too early. No stream object is available until the session is joined, so wait for `join()` to complete.

**What replaces `renderVideo()`?**
Use `attachVideo()`, since `renderVideo()` is deprecated. The app takes the VideoPlayer element that `attachVideo()` returns and appends it to the DOM.

**Why is `ZoomVideo` missing when the SDK comes from the CDN?**
The CDN build exports under a different name, `WebVideoSDK.default`. If the SDK fails to load at all, note that ad blockers and some networks may block `source.zoom.us`. The remedies are to allowlist it or to adopt a permitted fallback strategy.

**Can a command reach someone in another session?**
No. The command channel, which participants use for custom signaling, is session-scoped. It does not extend across different sessions, and both the sender and the receiver have to be in the same session.

**Which documents should be read first?**
The skill ranks three as most critical. Common Issues addresses the undefined `getMediaStream()` result, video that does not display, and the `renderVideo()` deprecation. The SDK Architecture Pattern is the master document. The Singleton Hierarchy is a 4-level map for navigating to every feature.